**Code intelligence and more terminals for Claude Code**

Jumping to a definition, finding references and reading hover documentation are code intelligence features that Claude Code gained through a tool built on the Language Server Protocol (LSP). People working in Kitty, Alacritty, Zed or Warp received something else in that update: those terminals became supported by the `/terminal-setup` command. The release that brought the LSP tool and this terminal support was Claude Code 2.0.74.